`customer-support-cobrowsing.md` is a use-case guide in the Zoom plugin, a Claude plugin for planning, building and debugging Zoom integrations. The plugin lives at `partner-built/zoom-plugin` in the GitHub repository anthropics/knowledge-work-plugins, and the guide's path inside it is `skills/general/use-cases/customer-support-cobrowsing.md`. Titled "Customer Support Co-Browsing", the guide covers how to enable real-time collaborative browsing between support agents and customers. It names two purposes for that shared browsing: resolving issues efficiently and helping customers complete forms.